# New Lesson or Existing Lesson: Comparing Two K-12 Skills

Anthropic's anthropics/k12-teacher-skills repository contains two skills that can both yield leveled classroom materials. The line between them is whether the lesson already exists.

| | `k12-lesson-plan-creation` | `k12-lesson-differentiation` |
|---|---|---|
| Starting point | A lesson to be built from scratch | A lesson that already exists |
| Result | A standards-aligned, teacher-ready lesson plan, student-facing materials and a teacher observation template | Tiered versions (below, at and above proficiency level) and adaptations for specific student needs, with core content consistent across tiers |
| New lesson with leveled materials | Handles the whole request | Should not also be invoked |
| Differentiating an existing lesson | Not for this | The skill to use |

`k12-lesson-plan-creation` is written for K-12 teachers of math, ELA, science or social studies. Consider a teacher who asks for a new fractions lesson with three levels of practice. According to the skill's description, a new lesson that asks for differentiated, tiered or leveled materials is "still ONE planning request." The leveled practice is therefore built inside the lesson package, with no second skill involved.

A teacher who brings last year's fractions lesson and wants it tiered is in the opposite position. The planning skill's description excludes that case and names `k12-lesson-differentiation` as the one to use.

The description of `k12-lesson-plan-creation` also rules out several other requests. Grading, a rubric, assessment feedback, a quiz and a standards lookup should be answered by Claude directly, without loading the planning skill. Passage rewrites fall outside it as well.